# Code review: a per-model token report for the Admin Messages Usage API

A teammate wrote this Python draft to rank Claude models by token consumption. It calls Anthropic's Admin Messages Usage API. `url` is `https://api.anthropic.com/v1/organizations/usage_report/messages`, `headers` carries the Admin API key, and `start` and `end` are UTC timestamp strings.

```python
params = {"starting_at": start, "ending_at": end, "bucket_width": "1d"}
response = requests.get(url, headers=headers, params=params, timeout=30).json()
usage = {}
for bucket in response["data"]:
    for result in bucket["results"]:
        model = result.get("model", "Unknown")
        usage[model] = usage.get(model, 0) + result.get("output_tokens", 0)
```

**Comment 1: nothing asks for a model breakdown.** Add `"group_by[]": ["model"]` to the parameters, then read each result's `model` field.

**Comment 2: only one page is read.** The endpoint signals more data with `has_more` and supplies `next_page`. Resend the same parameters with `page` set to that value until `has_more` is false or `next_page` is empty.

**Comment 3: bound the new loop.** The Claude Cookbook's example uses `max_pages = 10` to avoid infinite loops and accumulates totals over all pages it fetches.

**Comment 4: output is only part of the total.** The Cookbook's per-model figure adds uncached input, output, cache creation and cache reads. Cache creation is a nested object, `cache_creation`, whose `ephemeral_1h_input_tokens` and `ephemeral_5m_input_tokens` must be summed.

```python
params["group_by[]"] = ["model"]
usage, next_page, max_pages = {}, None, 10
for _ in range(max_pages):
    current = params.copy()
    if next_page:
        current["page"] = next_page
    response = requests.get(url, headers=headers, params=current, timeout=30).json()
    for bucket in response.get("data", []):
        for result in bucket.get("results", []):
            cc = result.get("cache_creation", {})
            tokens = (result.get("uncached_input_tokens", 0)
                      + result.get("output_tokens", 0)
                      + cc.get("ephemeral_1h_input_tokens", 0)
                      + cc.get("ephemeral_5m_input_tokens", 0)
                      + result.get("cache_read_input_tokens", 0))
            model = result.get("model", "Unknown")
            usage[model] = usage.get(model, 0) + tokens
    next_page = response.get("next_page")
    if not response.get("has_more", False) or not next_page:
        break
```